Amara, a nurse educator, has a staff presentation to outline and wants to work out which parts suit AI, but she stares at the empty chat box without knowing how to ask. Claude Academy's AI Fluency Framework Foundations course supplies an example opening message for building a delegation plan with Claude, that is, a plan for which parts of a task go to the AI and which do not:

```
Hi Claude, I'm preparing how to [insert task] and want to discuss with you what a delegation plan may look like for figuring out which parts I should delegate to an AI like you vs. not. Can you help me with this?
```

Amara starts a conversation with Claude, pastes the prompt and replaces `[insert task]` with "outline a presentation for new staff." The message asks Claude to discuss the division of work, not to write the outline.